`/create-docker-mcp-tunnel`, in the mcp-tunnels plugin, checks that the user has filled in the tunnel token without ever printing it. A quiet `grep` looks for a line starting with `TUNNEL_TOKEN=eyJ` in `.env`. A second command loads the file's values into the shell for the OpenSSL and config steps. `$DIR` is the deployment directory:

```bash
cd "$DIR" && grep -q '^TUNNEL_TOKEN=eyJ' .env && echo "token looks set" || echo "token NOT set — edit .env"
cd "$DIR" && set -a && . ./.env && set +a && echo "domain: $TUNNEL_DOMAIN"
```